"We only generate the simple report, so does the path format matter?" The question comes from an engineer whose Claude API app builds online birthday invitations. Her eval runner currently records each file by its full location on her laptop.

It does matter. In the `/claude-api hillclimb` workflow, every attachment `ref`, whether in `results.jsonl` or in a trace file, should be relative to the flow root, the directory that holds variant folders such as `baseline/` and `v2/`:

```json
"attachments": [{"kind":"html","ref":"v2/out/case_3.html"}]
```

The rule covers both report types because both depend on the path. The full viewer follows it to render the invitation in the Transcripts tab. The lite report renders no artifacts and links each trace file, so she and the analyzer (the step that reads transcripts between rounds) open the referenced file directly.